# Design note: why tool code moves to MCP Servers

## Context

Connecting Claude to a large service by hand produces a great deal of code. GitHub illustrates the scale, with repositories, pull requests, issues, projects, and many more features. Covering it completely takes an enormous number of tool schemas and functions. The cost goes beyond the first draft, because the developer who writes that code also tests and maintains it. This is the problem that the Model Context Protocol (MCP) addresses.

## Design

MCP relocates two responsibilities. Tool definitions and tool execution leave the developer's server and move to dedicated MCP Servers, which are specialized components that handle the heavy lifting. The developer no longer builds every tool function.

The developer's server stays in the system with two connections:

- It is the MCP Client, the party that connects to MCP Servers.
- It exchanges messages with Claude.

In a GitHub application, the developer's server therefore talks both ways with Claude and both ways with a GitHub MCP Server, and the tools in that MCP Server call GitHub.

## Where the servers come from

The design depends on someone implementing the MCP Servers, and MCP leaves that role open, since anyone can create an implementation. Frequently the author is the service provider itself, producing an official server for its own service. As an example of the pattern, AWS might release an official MCP Server containing tools for its various services.

## Consequence

A developer who connects to an existing MCP Server gets tools for a service without authoring the long list of schemas and functions that a hand-built integration would need.